So that an agent can query and act across a whole organization from the terminal, one Claude Code plugin relies on a permission-aware map of the user's tools. The map covers four kinds of things: people, content, activities and relationships. The technology behind it is Atlassian's context graph, and the plugin it powers, by the account of its marketplace listing, is Atlassian Teamwork Graph CLI.